**Preflight: the last review before an eval's first full paid pass on a Claude app**

A newly built eval gets one more inspection before it runs every case against Claude at full cost. The instrument is a five-area health checklist:

- task design
- harness design
- metrics hygiene
- grader design
- the eval's ability to detect the change being measured

By this point the checklist should be familiar, since its items are construction requirements that the runner (the script, CLI or test suite that executes cases), the grader and the case set meet by default. It is also the verification applied to an eval that someone brings in ready-made.

Alongside that review, confirm three decisions from the start of the project.

| Check | Passing condition |
|---|---|
| Entry point | The runner targets the function, endpoint or script that turns a user input into the output that matters. Its model, provider, system prompt, tools and output form (text, JSON, a tool trajectory or a file) are known. |
| Provider | All runner code, including judge calls that have a model grade outputs, uses the app's own provider client class and model-ID format. |
| Per-case fields | Each case records `model`, `usage` and `stop_reason`. |

The provider is one of the first-party Anthropic API, Claude Platform on AWS, Amazon Bedrock, Vertex AI or Foundry. An app on Foundry, for example, needs a runner and judge written for Foundry.

The per-case fields are what let the report derive cost and flag truncation. They can go missing when the entry point is a streaming proxy or wrapper that does not surface them. The remedy is small and additive: extend the final event so that it carries the three fields for the runner to record.